Getting Claude to analyze your own data file in its sandbox takes three steps on the Claude API: a Files API upload, a reference to the uploaded file in the user message, and the code execution tool in the request. The reference travels beside your text instructions in a `container_upload` block holding the `file_id`. The Python SDK version looks like this:

```python
client = anthropic.Anthropic()
file_object = client.files.upload(file=Path("data.csv"))

content = [
    {"type": "text", "text": "Summarize the columns in this file"},
    {"type": "container_upload", "file_id": file_object.id},
]

response = client.messages.create(
    model="claude-opus-5-6",
    max_tokens=4096,
    messages=[{"role": "user", "content": content}],
    tools=[{"type": "code_execution_20250825", "name": "code_execution"}],
)
```